Tunnel client limit and Docker network: these two conditions for a no-gap change to a Claude Enterprise MCP tunnel aren't about what `docker-compose.yaml` contains. The no-gap change starts a second Docker Compose project on a single host before stopping the first. The limit condition requires that the tunnel be below its tunnel client limit. The network condition requires that your MCP servers not use the first project's Docker network, because the new project receives a network of its own. Failing either one means deploying with a gap, whatever the Compose file looks like.